Enabling Access Transparency for a Claude Platform organization or workspace starts the recording of human access by Anthropic personnel, though a delay of up to 2 hours might pass before content is covered. Content written earlier and still in the retention window might generate events when accessed, but Anthropic gives no guarantee of coverage for it. Treat the enablement date as the point where reliable coverage begins.